**Q: I maintain a C# wrapper that targets several Claude models and never sets `Thinking`. Anything to handle per model?**

Yes, because the default varies. With `thinking` omitted (`Thinking` in the C# and Go SDKs), thinking is on for Claude 5 and later models and Claude Mythos Preview, and off for all other models.

For the thinking-on group, make two adjustments. First, select content blocks by `type` rather than by position, since a response can start with `thinking` blocks. Second, leave room for thinking in the output cap. That cap is `max_tokens` in the API, spelled `MaxTokens` in C# and Go and `maxTokens` in Java and PHP.